A deploy step for a recipe chatbot fetches Claude throughput ceilings for the model named in its config file, and one morning it fails with a 404. The step uses the Rate Limits API, which requires Admin API credentials, through the Python SDK:

```python
client = anthropic.Anthropic()

rate_limits = client.organization.rate_limits.list(model="claude-opus-5-6")
```

On `/v1/organizations/rate_limits`, the `model` query parameter selects the rate limit group (a shared set of limits) containing the given model ID or alias. When the string matches no group, the endpoint answers with a 404 error. Any model that the organization has access to matches its group, so the developer should check the configured string for a typo and confirm that the organization can access that model. Calling `list()` without `model` returns all entries, and their `models` lists show which strings match.